Claude Enterprise user management in the Admin API is made up of five resources that share the base URL `https://api.anthropic.com/v1/organizations/`. Members live at `users` and invites at `invites`. Groups use `rbac_groups`, while group members sit one level deeper at `rbac_groups/{rbac_group_id}/members`. The fifth resource, custom roles, is found at `rbac_roles`. Together they let a claude.ai organization manage its people programmatically.